**My settings file says `"model": "haiku"`. I resumed an old Haiku 4.5 conversation and it came up on Haiku 5.5. I thought resuming always kept the original model?**

It usually does, but your setting triggers an exception. When the Claude Code `model` setting is `haiku` and the session was saved on a Haiku or Sonnet model, a resumed session follows the model priority order rather than its saved model. Once `haiku` resolves to Haiku 5.5, as it does on the Anthropic API, a session saved on Haiku 4.5 resumes on Haiku 5.5.

A similar rule covers `opusplan`, the mode that uses `opus` during plan mode and `sonnet` for execution. With that setting, a session saved on an Opus or Sonnet model also follows the priority order. To pick the model at resume time, pass `--model` or set `ANTHROPIC_MODEL`.